Customer satisfaction score (CSAT) measures how satisfied customers are with their interaction with a Claude support chatbot. It is usually collected through post-interaction surveys, and the aim is 4 out of 5 or higher. Average handle time (AHT) is the average time that the chatbot takes to resolve an inquiry. AHT has no fixed numeric target because it varies widely with the complexity of issues; the general aim is a lower AHT than human agents achieve. Both are business-impact metrics.